**A skeptical operator writes:** We never configured any retention on our Docker Compose install of self-hosted Claude Managed Agents, so I figure nothing expires and I can skip the cleanup step of the rollback. Also, our old release may predate the feature.

**Answer:** Leaving it unconfigured doesn't disable it. Idle cleanup, which deletes a session's `/workspace` files after the session sits idle, has a default limit of 7 days on Docker Compose. For a rollback, add this line to any `.env` that lacks it, in both the old and the new Compose directories:

```bash
CMA_SANDBOX_WORKSPACE_KEEP=0
```

Your second worry isn't a problem either. The setting is safe on a release that has no idle cleanup.